**triggering-examples.md in the plugin-dev plugin**

The file `triggering-examples.md`, titled "Agent Triggering: Best Practices", is a reference document in the agent-development skill of plugin-dev, the toolkit for building Claude Code plugins in Anthropic's anthropics/claude-plugins-official GitHub repository. It sits at `plugins/plugin-dev/skills/agent-development/references/triggering-examples.md`. The document describes itself as a complete guide to writing trigger descriptions, the text that states when an agent should be used, so that the agent is dispatched reliably.